# Notebook entry: wiring up two unattended queue agents

Two Claude Managed Agents agents work the support queue today, one sorting new tickets and one flagging duplicates. Neither acts for a particular user, so they get workload authorization grants (WAG), the by-request Claude API beta that lets each agent call the OAuth-protected MCP server as itself. Had either one been reading a specific person's email, the right choice would have been that person's token, stored in a vault.

First came the vault, created with the Python SDK, where `client` is the SDK client:

```python
vault = client.beta.vaults.create(display_name="Service accounts")
print(vault.id)
```

One vault serves both agents. The credential points at a server and not at a caller, so the sorter's grant carries the sorter's agent ID, the duplicate-finder's grant carries its own, and each receives a separate access token.

The printed ID goes into the next call, `POST /v1/vaults/{vault_id}/credentials` on api.anthropic.com. It is sent with `anthropic-version: 2026-10-21`, `anthropic-beta: managed-agents-2026-04-01`, `content-type: application/json` and this body:

```json
{
  "display_name": "Tickets",
  "auth": {
    "type": "wag",
    "mcp_server_url": "https://mcp.example.com/mcp",
    "scope": "tickets:read"
  }
}
```

For the `Authorization: Bearer` header, `ant auth print-credentials --access-token` supplied a CLI sign-in token. Another supported credential would have worked in the same header.

A teammate asked about piping the `auth` object into the `ant` CLI instead. That is risky, since some releases lose `scope` on standard input and report nothing. The CLI version saved for reuse passes it as a flag, with the example vault ID to be swapped for the real one:

```bash
ant beta:vaults:credentials create \
  --vault-id vlt_011CZkZDLs7fYzm1hXNPeRjv \
  --display-name Tickets \
  --auth '{type: wag, mcp_server_url: "https://mcp.example.com/mcp", scope: "tickets:read"}'
```